Holding one master credential seemed simplest to the integration engineer at a farm equipment cooperative. She loops over the branches, asks for each branch's records in turn, and never sees the per-branch sign-in copies that a colleague's script shows.

In the Claude Platform Compliance API, the Activity Feed records sign-ins once for the parent organization and copies them to linked organizations. The key determines what comes back. A key restricted to one organization returns that organization's copies. A key for the parent organization never returns copies, and filtering by `organization_ids[]` does not change that.

She can use each branch's own key for copies, or keep the parent key and leave out `organization_ids[]` to read the original activities:

```bash
curl --fail-with-body -sS \
  "https://api.anthropic.com/v1/compliance/activities?limit=100" \
  -H "x-api-key: $ANTHROPIC_COMPLIANCE_ACCESS_KEY" \
  -H "anthropic-version: 2026-10-21"
```